An activist about to publish findings on a large corporation's old equipment worries that one wrong statement could bring legal trouble. Evan Dreyer, organizer of the Tahoe Lead Removal Project, voiced the same concern in Anthropic's case study about the campaign to remove lead cables from Lake Tahoe. "We needed to maintain complete objectivity in our analysis since any inaccuracies could expose us to legal challenges," he said. In his view, Claude met that need: "Claude's capabilities were transformative for creating defensible, fact-based research." The project used Claude to analyze historical Bell Systems papers, environmental reports and legal filings, and Dreyer presented an objective analysis of the historical papers on the group's website.